**Case study: a tunnel that dropped when the direct route closed**

Consider a hypothetical operator, Tomás, who runs a Claude Enterprise MCP tunnel on Helm and is asked to send its outbound traffic through the network's HTTP forward proxy. He applies his change, runs the Verify connection checks, sees them pass, and tells the network team that it can close the direct route to Anthropic. The tunnel client then loses its connection.

**Cause.** The tunnel client never received the forward proxy's address. A client in that state goes straight to Anthropic, and the Verify checks pass because it really is connected. The gap shows only when the network team or the egress policy removes the direct route.

**The missed step.** The evidence that traffic crosses the forward proxy comes from the tunnel client's `doctor` command, which shows how the client connects to Anthropic. For a stack that is already running, the network team should hold the direct route open until that check passes.

**Repair.** `doctor` would have shown a `relay.anthropic.com` hostname with no `path` line naming the forward proxy. That result has a defined fix:

1. Give the tunnel client the forward proxy's address. On Helm, it belongs under `tunnel.client.extraEnv`.
2. Delete any `NO_PROXY` entry that matches the hostname.
3. Apply the change to the stack.
4. Run `doctor` again.

**Request to the network team.** Tomás rewrites it with three items: apply the required forward proxy settings, put neither a time limit nor a size limit on the connection (a rule for every forward proxy, whatever the product), and leave the direct route open until he reports a passing `doctor` check.